A pooled group budget, a group's shared monthly amount on Claude Enterprise plans (beta), sends alerts when it reaches 50%, 75%, 95%, and 100% of that amount. At each threshold, everyone with the Billing permission gets an email, and a notice for the group appears on the admin home page. Clicking "View group" in the notice leads to the group's row, and the notice can be dismissed after the admin has acted on it.